**Q: Am I right that the charts in the Claude Code ROI report are supposed to be Mermaid diagrams?**

You are. The Claude Code ROI report generation prompt in the anthropics/claude-code-monitoring-guide repository ends with two instructions to Claude: "Use Mermaid diagrams for visualizations. Reference specific Linear ticket IDs where relevant." The first sets the format for visuals, including those in the cost analysis, which the prompt requests with visualizations. The second asks Claude to cite particular Linear tickets by ID, though only where they are relevant. The prompt runs through `claude -p` and has Claude use the Linear MCP integration for the team's Linear data.